**Q: What's `--renew-before=720h` doing in the MCP tunnel's renewal command? Will a daily run give me a new cert every day?**

No. 720 hours is 30 days, and the command renews the proxy's 90-day server certificate only when 30 days or less remain. For a Claude Enterprise MCP tunnel on Docker Compose, the full command is:

```bash
cd /path/to/mcp-tunnel && docker compose run --rm -T setup renew-cert --output=dir:/data --renew-before=720h
```

Swap in your deployment directory's path and run it once by hand before you schedule it. A new install logs `server certificate not yet due for renewal; skipping`, which is the expected result. Installs that use their own server certificate don't use this command.